"Take Claude out of the fleet channel," says a one-line ticket at a school-bus routing company. That could mean three things, so the developer asks which before editing the channel's `anthropic_beta_claude_tag_slack_channel` resource in Anthropic's Terraform provider. The resource configures Claude in Slack through the Claude Tag API, a beta limited to Claude Enterprise organizations.

- **Claude should be off:** keep the resource and set `enabled = false` in `settings`.
- **Terraform should stop managing the channel, which stays in Claude Tag:** replace the resource block with a `removed` block that sets `destroy = false`.
- **The channel should leave Claude Tag entirely:** destroy the resource.

The third option can't be reversed. It deletes the channel's settings, sessions, memory, and other Claude Tag data. The dispatchers turn out to want only a silent Claude, so `enabled = false` settles the ticket.